The slack-search skill is a guidance file in the partner-built Slack plugin of the GitHub repository anthropics/knowledge-work-plugins, stored at `partner-built/slack/skills/slack-search/SKILL.md`. Its description reads: "Guidance for effectively searching Slack to find messages, files, channels, and people". The skill names two kinds of occasion for its use. One is a user's request to locate messages, conversations, files or people. The other is the need to gather context before answering a question about what's happening in Slack.